**Identity & Access set to Manage in Claude Enterprise**

Identity & Access is an admin permission in Claude Enterprise custom roles. Set to Manage, it covers editing roles and groups. Because that includes changing the holder's own role definition, it is the only case in which a member in a custom role can give themselves more access. Reserve Identity & Access at Manage for trusted security and IT administrators.